Under the `gateway` provider, `model_map` holds every model that a self-hosted Claude Managed Agents server uses. `gateway` is the `inference.provider` value that sends model calls to a model gateway that you run. A model newer than the server's release gets no special procedure there: you add it to `model_map` just as you added the earlier ones, and you restart your servers once the setting has changed.